**Which cap wins for a developer in several capped groups**

Suppose a developer on a Claude apps gateway belongs to two groups, each with its own spend cap. By default the tighter cap is the one enforced. An administrator who wants the looser cap to govern can switch the behavior, and the change affects what `/effective` returns as well as enforcement itself. The switch is `admin.group_limit_mode` in `gateway.yaml`, changed from its default of `min` to `max`.

```yaml
admin:
  group_limit_mode: max
```